The owner of a small bakery writes her own newsletter and has never had anyone qualified to review it. Hiring a professional to read each draft is out of reach, and she wonders whether people in her position have any other route to good feedback.

Nathan Baschez, founder of Lex, argues that they now do. Lex is an AI-powered writing platform that uses Claude. In Anthropic's case study on the company, he said: "Before AI, very few people had access to a good editor. Now, anyone can have instant access to high-quality writing assistance."

His claim contrasts two periods. Earlier, good editing reached very few people; now, in his view, help is available to anyone, instantly. In Lex, the baker could highlight a passage and tag the AI in a comment for specific feedback or revisions.